Activities that belong to an account, the Compliance API Activity Feed entries tied to a member and not to one organization, are returned only to a key for the parent organization. An organization that has no parent organization does not receive them at all. A key for one linked organization gets something narrower: copies of sign-ins and sign-outs, which are separate entries whose `organization_id` is that linked organization. Types such as `step_up_authentication_failed` and `account_deleted` have no copies, so that key does not return them.